# Questions and answers: connector and Cowork tools under Claude Code permissions

**How do claude.ai connector tools show up in Claude Code?**
When Claude Code fetches a connector itself, each tool is named `mcp__claude_ai_<server>__<tool>`.

**Our organization set a connector tool to `ask`. Can a user's allow rule override that?**
No, provided the setting reaches Claude Code in that user's session. Allow rules for the tool stop having any effect, and each call that Claude makes produces a permission prompt.

**Does a more permissive permission mode get around it?**
Neither `auto` mode nor `bypassPermissions` mode suppresses that prompt.

**What happens where no one can respond?**
Claude Code denies the call in `dontAsk` mode. It also denies the call during a `-p` run that has nothing to answer the prompt.

**Which tools run shell commands and web fetches in Cowork?**
A Cowork session in the Claude Desktop app gives Claude `mcp__workspace__bash` for shell commands, which it uses rather than the built-in `Bash` tool. Web fetches have a counterpart named `mcp__workspace__web_fetch`.

**Do our existing `Bash` and `WebFetch` rules govern those Cowork tools?**
Deny rules do when they name the whole tool. This entry stops Claude from running shell commands in Cowork:

```json
{
  "permissions": {
    "deny": ["Bash"]
  }
}
```

A `Bash` allow rule stays with the built-in tool and is never used for `mcp__workspace__bash`.